While sorting notes for a mobile app company, an analytics engineer hesitates over where subscription tables, login records, session events and retention figures each belong. The domain files suggested by the data-context-extractor skill in Anthropic's Data Analyst plugin divide these topics among four reference files, one per area of data:

- `revenue.md` covers billing, subscriptions, ARR and transactions.
- `users.md` covers accounts, authentication and user attributes.
- `product.md` covers feature usage, events and sessions.
- `growth.md` covers DAU/WAU/MAU, retention and activation.

By that division, the engineer files the subscription tables in `revenue.md` and the login records in `users.md`, since they concern authentication. Session events go in `product.md`, and retention figures go in `growth.md` beside activation and the DAU/WAU/MAU measures.